An auditor's assistant at a trading firm has an invoice number and nothing else. The firm's ledger holds a large number of transactions, and she wonders what extra detail would help find the right payment.

The answer is the date. When a user has given no transaction hash, the `tres-invoice-bill-matching` skill in the TRES Finance plugin for Claude Code tells Claude always to ask for the transaction date or an approximate date range before moving on. The skill's reason is that ledger volume is high and date is the single most useful filter for narrowing candidates, in both directions: transaction to bill and bill to transaction. Claude is also told to offer: "If you happen to have the tx hash, paste it now — it pins the match exactly."